**Choosing a different model tier for each role on an agent team**

A team that has a web researcher, a case-study picker and a pricing modeler does not have to run all three on the same model. Claude Managed Agents (beta) allows this mix because each teammate is defined separately as a complete agent, with a model, a system prompt and a toolset of its own. The coordinator, the agent that sequences their work, only lists them. That list is the `"agents"` roster within the `multiagent` field passed to `client.beta.agents.create` in the Python SDK. The Claude Cookbook's sales-proposal example (May 3, 2026) defaulted to `claude-opus-5` for every role.